Diego is a freelance web developer who has never sent a request to Claude from code. His client wants a chat feature on Amazon Bedrock that carries a back-and-forth conversation, shows replies as they arrive and sometimes returns data in a fixed shape.

The place to begin is "Working with the API", the first module after the introduction in Claude Academy's "Claude with Amazon Bedrock" course. Its lessons match his list. "Accessing the API" and "Making a request" get him started. "Multi-Turn conversations" addresses the back-and-forth, and "Streaming" addresses replies that appear progressively. "Controlling model output" and "Structured data" deal with the form of the response. The module also has lessons on "System prompts" and "Temperature", and it closes with a quiz on working with the API.